**Message state, credential, or header: why a read keeps failing on Claude Platform**

The trouble may lie with the message itself: it expired, it stopped being flagged, or none of your Safety Cases lists it. It may lie with the request instead. Your credential might be unable to read messages that were sent with a user profile, or the `anthropic-user-profile-id` header might not match the message. On Claude Platform, these are among the possible causes of a lasting 404 error when you read a flagged message through the Safety Cases API.